Which tool does your team already deploy with? For a new Claude Enterprise MCP tunnel, a team working with Argo CD, Kustomize, `kubectl apply` or Helm itself follows the setup called "Set up with Helm". A team that wants the tunnel stack on a Linux host follows "Set up with Docker Compose". Either setup is followed from the beginning. Choosing Kustomize or `kubectl apply` also fixes the certificate option, because both require your own server certificate.